`tool_result` blocks carry a tool's output back to Claude in the Messages API, and their placement in the conversation history affects later turns. Putting each block in a user message of its own "teaches" Claude, on `claude-opus-5-6` and the other models that support parallel tool use, to avoid requesting several tools in one response. Among the causes of lost parallelism, this formatting error is the most common.

```json
// Wrong: separate user messages reduce parallel tool use
[
  {"role": "assistant", "content": [tool_use_1, tool_use_2]},
  {"role": "user", "content": [tool_result_1]},
  {"role": "user", "content": [tool_result_2]}
]
```